**Q: When the international-expansion skill says finance or tax needs to be involved in a foreign hire, does it just hand me a list of teams to contact?**

No. Step 3, "Cross-functional triggers," of the international-expansion skill in the employment-legal plugin of Anthropic's claude-for-legal repository asks for more than a contact list. For every function that has to be brought in, Claude is told to spell out two things: what that function needs to do, and the specific questions legal should put to it. The instruction is blunt: "Do not just say 'loop in finance.' Draft the ask." The intended result is a set of written questions for each team, such as asking Finance whether mandatory employer contributions are budgeted in the comp model.